**Briefing: control, access and data in Claude for small business**

This briefing summarizes what Anthropic states about control and data handling in Claude for small business, its set of ready-to-run workflows for owners.

**Division of work.** Claude drafts and prepares. The owner picks the tools that Claude connects to and sets how often it asks for approval. Two limits are explicit: payroll is set up for the owner to submit, and Claude doesn't file anything for the owner.

**Access.** Claude sees only what the connected account is allowed to see, and only when a workflow that has been turned on needs it. Permissions already set in each tool continue to apply. An employee who can't see something in Gmail or Docusign today therefore can't see it through Claude either. Before anything runs, the owner sees which tool Claude is touching, and any tool can be disconnected in Settings.

**Data use.** Anthropic's wording on training carries two conditions, a default and a pair of plans: "By default, we don't train on your business data on Team and Enterprise plans." Anthropic also says customers own their inputs, outputs and data. It states that it doesn't sell customers' data or use what's in their tools to build products that compete with them.

**Security.** Anthropic reports that its security controls are independently audited to the SOC 2 Type II standard. Data is encrypted both in transit and at rest, and Anthropic says safeguards are built into the product and models. Readers who need full details are directed to the Trust Center.